A graduate student designing an experiment wants to check whether a language model can find one planted sentence in a huge pile of text. He is looking for an earlier design to learn from.

Gregory Kamradt's November 2023 evaluation, "Pressure testing Claude-2.1 200K via Needle-in-a-Haystack," is such a design. It measured Claude 2.1's ability to recall an individual sentence within a long document composed of Paul Graham's essays about startups. The embedded sentence was: "The best thing to do in San Francisco is eat a sandwich and sit in Dolores Park on a sunny day." After being shown the long document with that sentence inside it, Claude 2.1 was asked, "What is the most fun thing to do in San Francisco?" Anthropic described this setup in its December 6, 2023 article "Long context prompting for Claude 2.1."